**Turned it on in a browser, but it doesn't show in the app**

After you switch on Claude Science from a browser, the Claude desktop app needs a refresh, done by selecting **View > Reload**. Reloading is also the first thing to try whenever the plugin can't be found, on claude.ai or in the app. Being signed in to the wrong account is another cause to rule out. Pro, Max, and Ultra subscribers have two direct routes to the beta feature: the address claude.ai/science, and the desktop app's **Settings > Capabilities > Claude Science**.